`~~knowledge base` is how files in the design plugin of Anthropic's knowledge-work-plugins repository refer to whichever knowledge base tool a user connects. For this connector category, the plugin includes the Notion MCP server, meaning the connector for Notion. Three further products appear in the plugin's CONNECTORS.md as other options: Confluence, Guru and Coda. Any MCP server in the knowledge base category works with the plugin.